**Q: Beyond the Horizons site builder, where does Hostinger see its work with Anthropic going? I heard something about an email tool.**

The email tool is Hostinger Reach, an AI marketing assistant that designs and writes polished, mobile-ready emails. Anthropic's case study gives Reach as an example of the new features that the Hostinger team explores with each advancement in Claude's capabilities. Hostinger views its partnership with Anthropic as central to its long-term mission of simplifying technology and empowering creators. The case study describes the launch of Hostinger Horizons, the company's Claude-powered website and app builder, as just the beginning of that work.